`Example.attachments` holds the input artifacts for one row of a hillclimb eval set, as defined by state schema v2 in the claude-api skill. The field is optional and typed as an array of `Attachment` objects:

```ts
attachments?: Attachment[],     // input artifacts
```

In the report's transcript view, these artifacts render above the first user turn. A transcript `Turn` has its own `attachments` field for artifacts produced or consumed at that turn, and those appear below the turn's content instead.